**Replacing a routing table with AWS policies**

A payroll-question bot serves forty small businesses, each through its own worker process. A hand-written lookup table maps workers to clients, and one wrong row would send a worker into another client's project area. The vendor runs on Claude Platform on AWS.

With one workspace per customer, AWS identity and access management (IAM) can do the enforcing. An IAM policy that names a workspace's Amazon Resource Name (ARN) grants or denies access to that workspace, so each IAM principal (the AWS identity making the call) can be limited to a single customer's workspace. Each worker still names its workspace in the `anthropic-workspace-id` request header.

The vendor shouldn't expect the same boundary in the Claude Console. A session there covers the whole organization rather than one workspace, and certain Console pages bypass IAM checks.